**Support thread: three questions from one Create session dialog box**

> We have an MCP tunnel (Claude Platform, research preview) to a ticketing MCP server that wants a bearer token. I am creating a Claude Managed Agents session in the Console. I can't add the server to our existing agent, the card says **Needs vault**, and the environment shows a warning.

**Reply.** Taking these in order:

The dialog box on the Sessions page adds MCP servers only to a new agent. With the tunnel's workspace selected in the workspace picker, choose **Create new agent** from the **Agent** dropdown menu and enter a **Name**. The Console saves that agent when you click **Create session**.

The tunnel delivers traffic to your ticketing server but does not authenticate to it, so the bearer token has to come from a vault. Since the card shows **Needs vault**, go to **Credential vaults** and add a vault containing a credential for the URL on the **Resolves to** line. Had it shown **Connect**, you would click that and save a credential. Servers that need no authentication skip this.

For the warning that the environment blocks MCP servers, click **Edit environment**, which opens a new browser tab. Under **Networking**, put the host from **Resolves to**, for example `tickets.abcd1234.tunnel.anthropic.com`, in **Allowed hosts**. The recommendation is to leave **Allow MCP servers** unchecked. Click **Save** and go back to the first tab.

Before creating the session, remove vaults it does not need and select the checkbox confirming that you are authorized to use the one you kept. Then ask the agent to use a ticketing tool. A tool call followed by its result shows that the connection works.